Booking a squash court through a sports centre's chat assistant involves a tool call: Claude supplies the court and the time as tool input. The C# developer plans to glue the streamed fragments together in a `StringBuilder`, and to track the stop reason and usage in separate variables.

That plan duplicates work that the Claude API C# SDK already does. Deltas, the incremental pieces of a streamed reply, should not be concatenated to reconstruct the response. The SDK builds the final `Message`, which includes the content, tool inputs, stop reason and usage, and the booking code should read all four from there. When only the finished result is needed, one line produces it from a `MessageCreateParams` value named `parameters`:

```csharp
var message = await client.Messages.CreateStreaming(parameters).Aggregate();
```

If events must also be handled, a `MessageContentAggregator` passed to `.CollectAsync(aggregator)` yields the `Message` instead. Only one approach belongs on a stream, since each pass sends a new request.